While moving a reporting job to Claude Platform on AWS, Mei kept the old line `Authorization: Bearer $ANTHROPIC_API_KEY` and changed only the URL. She is unsure whether that line still belongs in a call that fetches Anthropic's messages to her organization.

That bearer header comes from the `api.anthropic.com` example of List Review Notices, the beta endpoint `GET /v1/compliance/review/notices` that lists Anthropic's compliance review notices. The example for Claude Platform on AWS authenticates differently: it signs the request with AWS SigV4, AWS's request-signing scheme, through curl's `--aws-sigv4` option.

```bash
curl https://aws-external-anthropic.$AWS_REGION.api.aws/v1/compliance/review/notices \
    -H 'anthropic-version: 2026-10-21' \
    --aws-sigv4 "aws:amz:$AWS_REGION:aws-external-anthropic" \
    --user "$AWS_ACCESS_KEY_ID:$AWS_SECRET_ACCESS_KEY" \
    -H "x-amz-security-token: $AWS_SESSION_TOKEN" \
    -H "anthropic-workspace-id: $ANTHROPIC_AWS_WORKSPACE_ID"
```

Mei drops the bearer line and adds the signing option. Its value has four colon-separated parts: `aws`, `amz`, her region, and `aws-external-anthropic`.